**Q: A teammate approved my pull request, and then I pushed again. Does Claude Approvals throw their approval away?**

It depends on whether the text of the diff changed. If the diff's text still matches the version your teammate approved, Claude Approvals can keep counting that earlier approval, provided GitHub hasn't dismissed it. If the diff's text differs from the approved version, earlier approvals can stop counting, and you may need a fresh one on the latest commit.

Teams that want some earlier approvals to survive a changed diff write the `reuse` key in their policy file, `.claude/approvals.yml`. That file holds the rules for who has to approve a pull request, and Approvals reads it from the default branch.